# Code review: tool policy in a Claude Desktop managed configuration

A colleague proposed this `toolPolicy` for a `managedMcpServers` entry with `server: "github"`. The policy maps MCP tool names to a permission.

```json
{
  "toolPolicy": {
    "issue_write": "ask-session",
    "label_write": "blocked"
  }
}
```

**Comment 1: change `ask-session`.** Claude Desktop stopped accepting that spelling on October 7, 2026, together with header maps written as a string or list, `inferenceGatewayAuthScheme: "auto"`, the older `managedMcpServers` entry forms and the `orgPluginSettings` record form. v2.37337.1 (2026-10-13) dropped the deprecation notices and reported these like any other invalid value.

**Comment 2: know the effect.** Since v2.37337.1, a value outside `allow`, `ask` and `blocked` blocked the tool, so `issue_write` is unusable here. A `toolPolicy` that isn't a map of tool names blocked all of the server's tools. The entry was kept with a configuration error instead of being dropped. Write `"issue_write": "ask"`.

**Comment 3: the `icon` on the team's remote entry.** v3.1623.0 (2026-10-20) accepted it on remote and local entries as a PNG or JPEG in a base64 `data:` URI, 4,096 characters at most. Other non-blank values were ignored with a configuration warning. Earlier releases ignored `icon` and kept the entry.

**Comment 4: `web_fetch` in `disabledBuiltinTools`.** Underscores or hyphens in a tool name raised a configuration warning from v2.37337.1. Use `WebFetch`. That entry, or bare `Bash`, applied to open Cowork and Chat conversations too when device management added it.

**Comment 5: `LSP` in `builtinToolPolicy`.** v3.1623.0 accepted every built-in tool name that its Claude Code publishes, `CronCreate` included. An earlier release dropped unknown names with a configuration error and, with none left, asked before each tool it knew.